Planning an upgrade of self-hosted Claude Managed Agents and want a way back to a release from before dynamic workflows (beta) existed? Timing matters. Once a single workflow run has happened, including a failed one, the only route to such a release is a backup that predates the run, and later changes don't survive the restore. To avoid that, prevent the first run: turn off dynamic workflows, which are on by default, before any agent starts one.